If a Code session in Claude Desktop on 3P still calls an MCP tool without asking after the administrator set `mcpScheduledTaskApprovalLifetimeDays` to `0` or `mcpPersistentAlwaysAllowEnabled` to `false`, a saved Claude Code allow rule can explain it, such as one created when a user chose **Always allow** earlier. The rule works until it is deleted, and for a scheduled task the place to look is `.claude/settings.local.json` in the project. Write tools of the built-in Microsoft 365 connector differ: a saved rule doesn't allow them in a scheduled run in the Code tab, or while `mcpPersistentAlwaysAllowEnabled` is `false`.